An agent at a property management company looks up dozens of maintenance records in one session. Olumide, who maintains it, notices that most of the conversation consists of lookups from much earlier that the agent has already dealt with, and they crowd the context window, the finite amount of text the model can work with.

The fit here is tool use clearing, one of the two strategies of Claude's context editing feature. Its identifier is `clear_tool_uses_20250919`, and it clears old tool results when the context grows large. Olumide can configure the trigger and the retention policy to suit his sessions. The other strategy, `clear_thinking_20251015`, targets extended thinking blocks instead, so it would not address piles of tool output. Both appear in the Claude Cookbook notebook written for Claude Sonnet 4.6.